Getting a Claude Code loop to reach an end, according to Anthropic's webinar on the subject, involves deciding what counts as done, giving the loop a budget, and putting in a checkpoint. Those three steps for building a loop that finishes are taught by Mark Nowicki, from Anthropic's Applied AI team, in the on-demand session "Startup Builds: Getting Started with Loops."